The head of research operations at a mid-sized biotech has a budget meeting on Friday and one question from finance: can the company pick a single Claude product for everyone? Her scientists analyze data, her medical writers work in documents, and her engineers maintain pipelines.

Anthropic's Claude Science product guide does not expect one product to cover all of that. It calls Claude Science the surface built for scientists and says that other Claude products cover the document, software and enterprise work surrounding scientific discovery. According to the guide, most life sciences organizations deploy more than one Claude surface. Her plan can follow the same division: Claude Science for research analysis, Claude Cowork or Claude for Microsoft 365 for document work, Claude Code for software engineering, and Claude Platform, Anthropic's API, for embedding Claude into company systems.